**Q: I've used Terraform for years, and I assume that since Anthropic's group data shows me the roles on each group, the same API lets me change them. Correct?**

That assumption does not hold here. In the Anthropic Terraform provider (`anthropics/anthropic`, in public beta), the `anthropic_rbac_groups` data source exposes `role_ids`, a List of String containing the RBAC (role-based access control) Role IDs attached to each RBAC Group. Role attachment is read-only on this API and is managed in the admin settings.

In practice, you attach roles to a group in the admin settings and use `role_ids` to see which ones are attached. One caution applies when reading the value: `null` means that role data was temporarily unavailable, and you should retry to tell that case apart from an empty list.